# Decision Guide: stdio or HTTP for the Managed Agents MCP Server

The TypeScript MCP server quickstart for Claude Managed Agents (`managed-agents/mcp-server-typescript` in anthropics/claude-quickstarts) has two setup paths. The client that will call the server decides which one applies. The project's CLAUDE.md accordingly tells Claude to read `./skill.md`, ask the user first which client is the target, and then follow the checklist for that path.

| Target client | Path | Entrypoint | Run command |
|---|---|---|---|
| Claude Desktop or Claude Code | stdio | `src/server.ts` | `bun run stdio` |
| claude.ai | HTTP, deploy, connector | `src/server-http.ts` | `bun run http` |

**Choose stdio** when the client is Claude Desktop or Claude Code.

**Choose HTTP** when the client is claude.ai. This entrypoint speaks Streamable HTTP and is attached as a custom connector after deployment. The path carries a specific warning in CLAUDE.md: the "What the token can reach" section must not be skipped, and `ALLOWED_AGENT_IDS` has to be set before anything is deployed.

**What the choice leaves unchanged.** The two entrypoints share a single tool set, so the available tools are the same on either transport. The two checklists also finish at the same point, with the `send_message → wait_for_idle` loop and relay-mode Project instructions. In that loop, `send_message` passes a message to the agent's session and `wait_for_idle` waits on the session's stream until it is idle, so the agent's reply can be returned.

The project's third command, `bun run typecheck`, checks types.